The `Cargo.toml` of the Rust MCP (Model Context Protocol) client tutorial, docs version 2026-07-28, lists seven crates in addition to `rmcp`, the Rust MCP SDK. Four of them are declared with a plain version string: `anyhow`, `jsonschema`, `serde_json` and `dotenvy`. The other three each enable one feature: `json` for `reqwest`, `derive` for `serde`, and `full` for `tokio`.

```toml
anyhow = "1.0.104"
jsonschema = "0.59"
reqwest = { version = "0.13", features = ["json"] }
serde = { version = "1.0", features = ["derive"] }
serde_json = "1.0.151"
tokio = { version = "1.53", features = ["full"] }
dotenvy = "0.15.7"
```